**What is the Patlytics plugin in the Claude marketplace for? Is it just a keyword patent search?**

Patlytics is a plugin listed in the Claude marketplace under the description "Prior art, claims, and portfolio search." It is not a keyword tool. According to its listing, Patlytics brings "concept-level, AI-native patent search" into the assistant, and the search is semantic, matching on the meaning of what you describe instead of on exact terms. Those characterizations are the listing's own wording for the product. In practice, the plugin is aimed at finding prior art, examining patent claims and searching a patent portfolio from inside Claude.